**Worked example: pricing three transactions with missing fiat values in TRES Finance**

Suppose a user of the TRES Finance plugin for Claude Code views cost basis results, and some assets without cost basis are neither spam nor virtual. The tres-cost-basis skill then has Claude query financial issues at HIGH severity. Three `missing_fiat` issues, each a sub-transaction with no fiat price, turn up.

The skill calls for an automatic lookup. Claude collects each issue's `assetClass.id` and `tx.timestamp` and sends one request per issue:

```graphql
query GetBatchPricing($requests: [GetBatchPricesByAssetClassRequest]!) {
  getBatchStatelessPricingByAssetClass(requests: $requests) {
    prices
    assetClassId
    symbol
  }
}
```

```json
{
  "requests": [
    { "assetClass": "4272", "currencies": ["USD"], "timestamp": "2018-06-18T19:13:45Z" },
    { "assetClass": "4272", "currencies": ["USD"], "timestamp": "2020-11-24T09:01:26Z" },
    { "assetClass": "9082", "currencies": ["USD"], "timestamp": "2020-11-27T20:06:54Z" }
  ]
}
```

The skill's sample message lists CHSB on 2018-06-18 at $0.015 per token, CHSB on 2020-11-24 at $0.085 and vBUSD on 2020-11-27 at $0.021, and ends with "Would you like me to apply these prices?" The bulk fiat edit runs only if the user confirms.

Had a request returned `prices: {}`, the empty object that signals no price data and is common for obscure, delisted or DeFi-wrapped tokens, Claude would retry with `apiSource` set:

```json
{
  "requests": [
    { "assetClass": "4272", "currencies": ["USD"], "timestamp": "2020-11-24T09:01:26Z", "apiSource": "COINMARKETCAP" }
  ]
}
```

After `COINMARKETCAP`, the order is `CRYPTO_COMPARE`, `REGULAR_FLOW`, `COINBASE`, `BINANCE`, `KRAKEN`. When every source is empty, the skill has Claude say so, ask the user for a manual price, and suggest an approximate value if it knows the token, for example about $1.00 for BUSD-pegged tokens.